Dashboards, developer tools, fintech products, healthcare interfaces, and enterprise apps are poorly served by a cream-and-serif look. Editorial pieces, hospitality sites, and portfolios, by contrast, carry that look well. The distinction matters when generating designs with Claude Opus 4.8, because off-white backgrounds with serif display type are its default house style for web UIs and slide decks.